Someone looking through Claude Compliance API export records for a document title, a file name or the exported contents will find none of the three, because the activity does not record them. What the record offers instead is the artifact's tagged ID. In the feed at `GET /v1/compliance/activities`, that ID is the `claude_artifact_id` field of the `claude_artifact_exported` activity.